How does an MCP server learn its public address once it sits behind a Claude Enterprise MCP tunnel? If it normally reads that address from `Host` or from forwarding headers, you set the tunnel hostname in the server's configuration. The reason is the tunnel's proxy, which adds no forwarding headers and removes several that a request might carry: `X-Real-IP`, `X-Forwarded-*`, `Forwarded`, `Cookie`, and similar request headers.